**Sentry and Linear: two MCP integrations for Claude Code compared**

When Anthropic announced remote MCP server support in Claude Code on June 18, 2025, it gave two example integrations, one with Sentry and one with Linear. Both rest on the same capability. MCP servers expose tools and resources, and Claude Code can access both kinds, which lets it draw context from third-party services (dev tools, project management systems and knowledge bases, for instance) and act inside them.

| | Sentry MCP server | Linear MCP server |
|---|---|---|
| What reaches Claude Code | Errors and issues from Sentry | Linear projects and issues |
| What it is used for | Debugging with the context of those issues | Working with the context of active projects |
| Stated benefit | The developer does not have to leave the terminal | Engineers stay in flow between tasks |
| Whose claim the benefit is | Anthropic's | Tom Moor's, Head of Engineering at Linear |

The Sentry example centers on debugging. The errors and issues become accessible from Claude Code, so the developer can debug using their context.

The Linear example spans more kinds of work. Moor said that, given structured, real-time context from Linear, Claude Code can pull in issue details and project status, and that engineers can stay in flow as they move between planning, writing code and managing issues. He summed it up this way: "Fewer tabs, less copy-paste. Better software, faster."